Twenty real bug reports, each from a public repository and complete with screenshots, formed one test job; a second version of that job consumed 2.6 times as many tokens. Anthropic ran a triage agent on both using an earlier Claude model with prompt caching enabled. Resizing the images and putting tools behind tool search produced additional savings in both cases. Those two measures are examples of input trimming on Claude Platform.